**`null` in report rows, as each SDK shows it**

`null` in the `claude_project_id` or `tags` field of a Usage and Cost Analytics API row (beta reports by project and project tag) reaches your code as a language-specific value.

| SDK | Missing project | Missing tags |
| --- | --- | --- |
| Python | `None` | `None` |
| Ruby | `nil` | `nil` |
| Java | `Optional.empty()` | `Optional.empty()` |
| Go | `""` | `nil` |

Go is the exception with two values: `ClaudeProjectID` is an empty string and `Tags` is `nil`.